**App name**, **What the app can do**, **Authentication mode**, and **Redirect URI** are the four values on the Claude Console form for a new app for signing in with Claude (beta). Open it with **Create** on the OAuth apps page. **App name** is shown to users as they approve a sign-in. **What the app can do** takes only **Sign in with Claude for individuals**. **Authentication mode** is your client type. **Redirect URI** is where the browser returns after sign-in, in your product or on your connector's authorization server.